A mobile developer named Farid dislikes the diff view that comes with Claude Code. He has his own idea of how it should work and asks whether the built-in one is fixed in place.

It isn't, because some built-in features of Claude Code ship as mods, which are small TypeScript functions that change how the product works. Anthropic's example at the October 1, 2026 launch was `/diff`, which is now a mod. Farid can turn it off in `/plugin`, or he can replace it with his own version.

Not every built-in feature is a mod yet. Anthropic said it plans to move more built-in features to mods over time. Its stated aim is to let users pare Claude Code down to a small core and add back only what they want.